# How to move a self-hosted sandbox setup to the claude-quickstarts version

These steps are for someone who set up the Claude Managed Agents self-hosted sandbox examples from anthropics/claude-cookbooks and wants the current version. Claude Managed Agents is Anthropic's hosted runtime for stateful, tool-using agents.

1. **Switch repositories.** Get the code from `managed-agents/self-hosted-sandboxes` in anthropics/claude-quickstarts rather than from `managed_agents/self_hosted_sandboxes` in claude-cookbooks. The examples are runnable apps, which is the kind of material claude-quickstarts holds. The cookbooks repository keeps notebook demos.

2. **Raise the SDK version.** The old minimum was 0.97. The quickstart needs at least 0.124 of `@anthropic-ai/sdk` or `anthropic`, since per-session secrets arrived in that version.

3. **Create the agent and the environment from files.** Both are now files, created with `ant apply`. For any of the five webhook-started providers, the pair to use is the shared one in `webhook-demo/`.

4. **Visit the Console only for the key.** Creating the environment by hand in the Console is no longer part of the process. Minting its environment key remains a Console step.

5. **Follow the provider's README.** There is no `docs/usage-guide.md` or `docs/upgrade-guide.md` to consult, because both were removed in the move. Each provider's README is a runbook in its own right that goes through setup, deployment, webhook registration and testing.